**Does an existing Claude Fable rate limit cover the newer model?**

It does not. The limit you have been using with Claude Fable 5.1 is shared with Claude Fable 5 and does not extend to Claude Fable 5.2, which is limited separately. A team cutting over a busy service should look at its rate limits first and move production requests afterward. The cutover itself replaces the model name `claude-fable-5-1` with `claude-fable-5-2`; on Amazon Bedrock, an inference profile ID is sent instead.